**Is there a way to get current public health numbers into Claude, like flu trends or overdose rates?**

Yes. PopHIVE Public Health Data is a plugin listed in the Claude marketplace, and it gives Claude access to near real-time public health data from PopHIVE dashboards. The listing names six areas of coverage: immunizations, respiratory diseases, chronic conditions, hospital capacity, injury/overdose rates and youth mental health trends. A question about respiratory illness falls under the second of those areas, and one about overdoses falls under the fifth. The datasets come from Yale School of Public Health, according to the listing.